# Where each `egress.gateway` value comes from

On Kubernetes, self-hosted Claude Managed Agents routes sandbox traffic through the egress gateway, the `cma-egress` proxy, after `egress.mode` in `cma-values.yaml` becomes `gateway`. This is the last installation step, and it follows the upgrade that enables the server's side. Each value in the new block traces back to an earlier choice or a `kubectl` command.

```yaml
egress:
  mode: gateway
  gateway:
    serviceIP: 34.118.224.53
    serverService: cma-server
    serverEgressService: cma-server-egress
    apiServerCIDRs:
      - 203.0.113.10/32
```

- **`serviceIP`** repeats the free IPv4 address in the cluster's Service range that you picked for the gateway. The address above is an example.
- **`serverService` and `serverEgressService`** take the two names printed by `kubectl -n cma-server get svc`. A new install calls them `cma-server` and `cma-server-egress`.
- **`apiServerCIDRs`** holds the cluster's API endpoint, also an example above. Running `kubectl get endpoints kubernetes -n default` prints its addresses and port.
- **`apiServerPort`** is absent here because it is needed when that port differs from 443.

One case changes the last two items. When Amazon VPC CNI enforces network policy, `apiServerPort` remains `443`, and `apiServerCIDRs` gains a second kind of entry: the `CLUSTER-IP` from `kubectl get service kubernetes -n default`, written as a `/32`.

Any other `egress` values already in the file are kept. The upgrade then applies the block:

```bash
helm upgrade cma kubernetes/chart --namespace cma -f cma-values.yaml --wait
```

Should Helm stop on a conflict over `.spec.replicas`, scale the dispatcher to one replica and repeat the identical upgrade command:

```bash
kubectl -n cma scale deployment cma-dispatcher --replicas=1
```